`"max_iterations": 5` caps an outcome's iterate, grade, revise loop at five iterations in Claude Managed Agents (beta). An outcome is a task graded against a rubric. This Python call sends one to a session that already exists:

```python
client.beta.sessions.events.send(
    session_id=session.id,
    events=[{
        "type": "user.define_outcome",
        "description": "Build a DCF model for Costco in .xlsx",
        "rubric": {"type": "text", "content": RUBRIC_MD},
        "max_iterations": 5,
    }],
)
```

`session` is the created session and `RUBRIC_MD` is a Markdown string of criteria. Without the cap field, the default is 3; the maximum is 20.